# Briefing: what a notebook in the Claude Cookbooks should look like

**Subject.** The notebook best practices in CONTRIBUTING.md of anthropics/claude-cookbooks, the repository of code and guides for building with Claude.

**Scope and explanation.** Each notebook covers one concept. It carries clear explanations and comments, and it includes expected outputs as markdown cells. Separately, the repository keeps notebook outputs intentionally, since they show users the results to expect.

**Reliability.** Authors are asked to test that a notebook runs from top to bottom without errors. Example API calls should use minimal tokens, and the code should include error handling.

**Credentials.** API keys come from environment variables. Locally, a contributor runs `cp .env.example .env` and adds a Claude API key to the new `.env` file. Inside the notebook the key is read this way:

```python
import os
api_key = os.environ.get("ANTHROPIC_API_KEY")
```

**Models.** Notebooks should use current Claude models, which CONTRIBUTING.md lists as:

- `claude-opus-5-5`
- `claude-sonnet-5-5`
- `claude-fable-5-1`
- `claude-haiku-5-5`

It describes `claude-haiku-5-5` as a good low-cost default for examples. Model aliases are preferred for maintainability when they are available, and dated model IDs are never to be used. The document points authors to https://platform.claude.com/docs/en/about-claude/models/overview for the current models, and it states that Claude automatically validates model usage in pull request (PR) reviews.